About four hours, compared with two to three business days previously, was the time Jamf needed to draft, review, and finalize a full communications package with Claude. Review also shrank: "The output quality was high enough that the review cycle dropped from three rounds to one." The package announced a change to the company's hardware refresh cycle policy. These figures, published in Anthropic's customer story on the Apple device management company, come from Melissa Dunham, Jamf's Senior Director of Information Technology.